**Heartbeats, acks, stops: one permission each, or shared? Claude Models on Google Cloud (Anthropic managed).**

They share one. The Google Cloud IAM permission `environments.processWork` authorizes five actions for a self-hosted sandbox worker: polling for work, updating a work item, acknowledging it, sending heartbeats for it and stopping it. The routes, in that order:

```
GET  /v1/environments/{environment_id}/work/poll
POST /v1/environments/{environment_id}/work/{work_id}
POST /v1/environments/{environment_id}/work/{work_id}/ack
POST /v1/environments/{environment_id}/work/{work_id}/heartbeat
POST /v1/environments/{environment_id}/work/{work_id}/stop
```

Of the three predefined roles, only `roles/claude.user` (Claude User) and `roles/claude.admin` (Claude Admin) hold it. A caller with only `roles/claude.viewer` gets HTTP 403 on all five routes. A worker also needs other permissions to run a session, such as `sessions.get` and `sessions.update`.